Three Claude Opus versions can generate output at an accelerated rate, each under its own terms. For `claude-opus-5-5` the option is available, for `claude-opus-5` it is a research preview, and for `claude-opus-5-6` it is offered on the two Google Cloud platforms: Claude Models on Google Cloud (Anthropic managed) and Claude Models on Google Cloud (Google managed). Two more IDs complete the list, `claude-fable-5-2` and `claude-mythos-5-2`, and both have it available. The Claude Platform feature these five share is fast mode, which provides up to 2.5x higher output tokens per second at premium pricing.